**`oidc.scopes` in Claude apps gateway**

`oidc.scopes` is the key in `gateway.yaml`, the file Claude apps gateway reads at boot, that sets the OpenID Connect (OIDC) scopes used for sign-in at your identity provider (IdP). Its default is `openid profile email offline_access`. Some IdPs reject scopes they don't recognize and stop the sign-in with an unknown or unsupported scope error. In that case, set `oidc.scopes` to exactly the list your IdP accepts. Whatever list you choose must include `openid`.